**`generate_embedding` applied to chunks**

`generate_embedding` is the Python function that the Claude Academy course "Claude with Google Cloud's Vertex AI" calls in the second step of its RAG (retrieval-augmented generation) flow. Given the document's text chunks, it converts each one into an embedding, a numerical representation that captures the chunk's semantic meaning. Once text is in this form, different pieces of it can be compared mathematically.

```python
embeddings = generate_embedding(chunks)
```